Both sources of Agent Skills, Anthropic and custom, plug into the Claude Messages API in exactly the same way. Each is specified in the same `container` structure, each requires the code execution tool, and each runs in the same execution environment. What differs is origin and management: Anthropic pre-builds and maintains its Skills, while developers upload custom ones and manage them through the Skills API. An Agent Skill of either kind is a folder of instructions, scripts, and resources that extends Claude.